**Compaction and the end of a turn in the Claude API**

A long conversation with the Claude API raises two questions for the application: how to manage a growing history, and how to tell why each response ended.

Compaction addresses the first. It is a beta feature in which the API automatically summarizes earlier context on the server. It starts when the input tokens reach the compaction trigger, which defaults to 150K. Compaction works on Claude Fable and Claude Mythos 5, 5.1 and 5.2, on Claude Opus 4.6 and later, and on Claude Sonnet 4.6 and later. The API returns a content block of type `compaction`, and the client has to send that block back in later requests. An application that stores only the text of each reply loses it, so the whole `response.content` belongs in the history.

The `stop_reason` field answers the second question. It records why the model stopped generating, and it takes one of seven values:

- `end_turn`
- `max_tokens`
- `stop_sequence`
- `tool_use`
- `pause_turn`
- `refusal`
- `schema_enforcement_failed`

Three of these concern where the text ends. A response marked `end_turn` finished naturally. One marked `stop_sequence` ran into a custom stop sequence. One marked `max_tokens` reached the limit set by the request's `max_tokens` parameter, and the remedy is a higher limit or streaming.